Standard pricing on Claude Platform on AWS goes with the option that lets inference route to any data center Anthropic operates, anywhere in the world. That option is the Global inference geography. The alternative confines inference to data centers in the United States and applies a 1.1x pricing multiplier; it is the US inference geography. The platform supports these two geographies.